Every tool call in a response from Claude needs its `tool_result` in the very next message of a Claude Messages API conversation, and the results come ahead of text or other content. The rule includes the async tools wait tool: if the last response called `wait`, that call must be answered like the others. Skipping a call, or placing content in front of its result, produces the 400 error "`tool_use` ids were found without `tool_result` blocks immediately after".